Nadia's review helper sometimes reports no changes after Claude Code switches Git branches, and sometimes attributes files to a command that never touched them while a subagent was working. She needs a way to know when the list is doubtful.

Three boolean flags in `tool_response.bashEditDiff` tell her. A `PostToolUse` hook receives that object when Claude Code (v2.1.269 or later) records what a Bash command changed in a Git repository. `skipped` is set for a Git command that moves the working tree, such as `git checkout` or `git stash`, so no diff is taken. `shared` is set when another Bash tool call, such as a subagent's, ran in the same repository at the same time, so some listed changes may belong to that command. `unavailable` is set when the diff is incomplete or couldn't be taken. The feature is best effort and in public beta.